A heating contractor wants to bid on a county maintenance contract that was issued as a request for proposals (RFP), and she must meet its formal requirements.

For an RFP response, the output template of the proposal-builder skill in Anthropic's Small Business plugin has compliance lead, "because a perfect price on a non-compliant submission loses." In the owner's review, a compliance check sits just below the price.

The template's made-up example, priced at USD 84,000 a year for three years, ticks off a USD 2M umbrella insurance policy, a current license and three commercial references. It flags prevailing wage, priced about 22% over standard labor, and asks the owner to confirm it. It then records the deadline (Aug 8, 2 pm), submission through the county portal, and a 15-page limit with 12 pages used.